**The agent in my Claude Managed Agents session produced a file. What's the Python to get it onto my machine?**

Find the file's ID in the Files API list scoped to that session, pass the ID to the download method, and write the content to disk:

```python
files = client.beta.files.list(
    scope_id="sesn_abc123",
    betas=["managed-agents-2026-04-01"],
)

content = client.files.download(files.data[0].id)
content.write_to_file("output.txt")
```

Here `scope_id` is the session ID, and filtering on it needs the beta header shown. The listing goes through `client.beta.files`, while the download uses `client.files.download`. This example saves the first listed file as `output.txt`. Files the agent writes to `/mnt/session/outputs/` are available this way in Claude Managed Agents, which is in beta.